Telling an agent when to launch many background agents is half of the instruction; the other half is naming the small jobs it should do itself, because every agent in a workflow run uses tokens. A Claude Managed Agents (beta) contract reviewer on `claude-opus-5-6` receives both halves: "You review contracts. When you're asked to review more than a few contracts, start a workflow run that reads them in parallel and combines the findings. Review one or two contracts yourself, without a run." That wording is the agent's `system` prompt, paired with dynamic workflows on the `multiagent_20261001` type (not on Amazon Bedrock).